For large engineering backlogs, the cloud consultancy Caylent has an internal harness named DevBench, and that harness is available to customers of one of its consulting practices. Claude Code is what each stage of that practice's engagements runs on. The practice is ACE, which stands for Anthropic Consulting and Engineering.